# The life of a web tool setting, stage by stage

This timeline follows the `web_search` and `web_fetch` settings of Claude Managed Agents (beta, header `managed-agents-2026-04-01`) through a session. The settings include the domain lists `allowed_domains` and `blocked_domains`.

**1. Definition.** The API validates the settings on agent create and update, and on session create and update when `tools` is supplied.

**2. First initialization.** The session re-examines the configuration the first time it initializes the tool. Earlier acceptance gives no guarantee here. If a setting has stopped being valid, the session emits `session.error`, goes back to `idle` and does not try again.

**3. Repair, if stage 2 failed.** Correct the setting by updating the session's tools. Apply the same correction to the agent, so that sessions created later begin with a valid configuration. Then send a new `user.message` to continue the session.

**4. Adjustment.** Domain lists are not frozen at creation. An idle session accepts a tools update, and the new lists hold until the session ends or is updated again. In a multiagent session, where several agents work in threads, each thread adopts them at its next turn. An entry written as follows in the `predefined_agents` list of `subagents` has no web settings of its own:

```json
{"type": "self"}
```

It tracks the current settings of the agent that the session runs, including lists changed mid-session.

**5. Grading.** In an outcome-driven session, the grader runs with neither `web_search` nor `web_fetch`. Nothing configured in the earlier stages gives it those tools.